**Spotting artifact exports by people from another organization**

A person from a different organization, for instance someone invited to an artifact by email, can appear as the exporter of that artifact. The Claude Compliance API logs the export in the artifact owner's organization, as a `claude_artifact_exported` activity returned by `GET /v1/compliance/activities`. The flag that marks the exporter as belonging to an organization other than the owner's is `actor_outside_organization`, which is true in that case. Every export activity includes this boolean field.